Checks A2 and A8 of Anthropic's binder-gauntlet skill both examine a designed protein binder without its target. A2, the monomer refold, folds the binder alone and requires pLDDT > 80 and RMSD to the designed monomer ≲ 1–2 Å; the skill notes that ≤ 3.5 Å bound-vs-unbound is BindCraft's filter. Fold-on-binding designs must be flagged explicitly. A8, self-association, co-folds two copies of each binder and flags a confident homodimer, especially one that buries the binding face, because designed binders have turned out dimeric by SEC-MALS.